The `review-pr` command in anthropics/claude-cookbooks tells Claude to wrap the Detailed Review in a collapsible `<details>` tag when posting to GitHub, to reduce noise. Its posting template collapses the Actionable Feedback list as well, while the Recommendation and Summary remain outside any `<details>` block and stay visible:

```markdown
## PR Review

**Recommendation**: APPROVE | REQUEST_CHANGES | COMMENT

### Summary
[summary]

<details>
<summary>Actionable Feedback (N items)</summary>

- [ ] items...

</details>

<details>
<summary>Detailed Review</summary>

[full review content]

</details>
```